A ferry operator's release script should halt whenever a change breaks how the timetable MCP gateway handles agent tokens. The developer needs a signal that a shell script can read.

Self-hosted Claude Managed Agents provides one through `check-gateway`, which sends the gateway valid and invalid agent identity tokens, the short-lived JWTs that name an agent:

```bash
./cma-server check-gateway -config check-gateway.yaml -agent agent_011CYm1BLqPXpQRk5khsSXrs \
  -url https://mcp-gateway.example.com/tickets || exit 1
```

For each request sent, the command prints one line with the gateway's answer. If the run passes, a line beginning `check-gateway: PASS` follows and the exit code is `0`. If it fails, the exit code is `1`, and a line beginning `check-gateway:` explains what went wrong. Because both outcomes share that prefix, the script relies on the exit code or matches `check-gateway: PASS` in full.